During match weekends, an amateur football league's staff see several Claude requests to the fixtures tools fail at the same instant. The developer finds that the outbound gateway closes any connection once it has carried a set amount of data.

That pattern fits how an MCP tunnel in Claude Enterprise works. The tunnel client connects over WebSocket to `elm.relay.anthropic.com` and `maple.relay.anthropic.com`, and all calls share the connection. Closing a connection ends the calls on it, so one cutoff takes down every call that was on that connection.

The fix is a request to the network team: set no size limit and no time limit on the tunnel client's connections through the forward proxy. These connections are long-lived at runtime. The request applies to any forward proxy, including one that does not intercept TLS.